**I've been using Claude Code for everyday tasks and feel like I've plateaued. Is the Code with Claude talk "Beyond the basics with Claude Code" just a tour of prompting tips, or does it get into setup and configuration?**

Its description points to setup and configuration and does not list prompting tips among its topics. The Code with Claude session "Beyond the basics with Claude Code" is billed as covering the mechanics that "separate basic Claude Code use from real leverage," and the description names four of them. The first is doing CLAUDE.md well. The second is using MCP to wire tools in. Third comes packaging a team's knowledge as skills, and the last is using auto mode safely.